**Which latency investigation method actually shows up on my Claude API bill?**

Only the timed baseline run does. It sends real requests to the Claude API so that your current setup can be timed, and those requests are billed. That makes it the most expensive of the three ways to find where time goes.

The other two involve no API charge. One is reading the timing logs your application already keeps, meaning per-call timestamps and `usage` objects. The other is reading the source code that builds requests and runs the agent loop. Ordered from cheapest, they are logs, code, then the timed run. Before any baseline run, work out the expected cost from token counts and current pricing, and get the spend approved.